**Q: Checking my reading of the claude-for-manufacturing supplier-caused flag: leaving out the contradicting-evidence field and sending it empty get different treatment from the consumer. Correct?**

Correct. The field is `evidence_against`, a list of strings that `root-cause-capa` must include in the flag. When it is absent as a field, `supplier-quote-request` blocks, since the absence means the producer did not follow its own ranking discipline. When the field is present but empty, the skill degrades instead: it proceeds with the sourcing work and states that no contradicting evidence was found. A missing field therefore stops the handoff, while an empty list lets it continue with that statement attached.